Asking Grafana Assistant questions in natural language and running observability investigations are two uses of the Grafana Cloud MCP server, where MCP means Model Context Protocol. The Grafana Cloud plugin for Claude comes with a component meant for connecting to that server and working with it effectively, and its coverage includes setup and OAuth authorization. The marketplace listing names this component grafana-cloud-mcp-tools.